**Q: Weird one: my plugin's agent shows up in Claude Code, but its description says "Agent from my-plugin plugin" instead of what I wrote, and my custom name is gone. What happened?**

Those symptoms point to frontmatter that Claude Code couldn't parse. A plugin agent in that state can still load, but all of its frontmatter fields are ignored. The agent then takes its name from the file, and the description falls back to `Agent from my-plugin plugin` for a plugin called `my-plugin`. Other settings you wrote, such as `model` or `tools`, are ignored too.

To find the affected files, run the validator in your shell from the plugin directory:

```bash
claude plugin validate .
```

Fix the frontmatter, then run `/reload-plugins` or start a new session.